# How to find a plugin marketplace and set its default with the Python SDK

The Plugins API manages the plugins of a Claude Enterprise organization and is called with an Enterprise Admin API key. Claude Platform (Claude Console) organizations and organizations with HIPAA readiness enabled cannot use it. Plugins are held in marketplaces, and this procedure gives one organization-owned marketplace a default installation setting, which governs who can use its plugins.

**Step 1: Look up the ID.** `GET /v1/organizations/plugin_marketplaces` returns your organization's marketplaces along with members' personal ones, newest `created_at` first. It needs the `read:plugins` scope. Narrow the results with `owner_type` (`organization` or `user`) or `source`; `limit` accepts 1 to 1,000. An empty marketplace is listed too, so you can get an ID to upload into, or to filter the plugin list by, before any plugin exists there. The library marketplace differs: it shows up only after something has been created in it, in claude.ai or through this API.

```python
import anthropic

client = anthropic.Anthropic()

for marketplace in client.organization.plugin_marketplaces.list(owner_type="organization"):
    print(f"{marketplace.id}: {marketplace.name}")
```

The loop requests further pages on its own.

**Step 2: Confirm the marketplace.** `retrieve` calls `GET /v1/organizations/plugin_marketplaces/{marketplace_id}`, also under `read:plugins`.

**Step 3: Write the default.** `update` calls `POST` on the same path, needs `write:plugins`, and returns the marketplace. You must send `default_installation_preference`, and no other field can be updated.

```python
marketplace = client.organization.plugin_marketplaces.retrieve(
    "marketplace_01Lp8uM5qS1yG6tV3aW4kQ7r"
)
print(f"name: {marketplace.name}")

marketplace = client.organization.plugin_marketplaces.update(
    "marketplace_01Lp8uM5qS1yG6tV3aW4kQ7r",
    default_installation_preference="available",
)
```

Plugins in the marketplace that lack their own organization-wide setting now report `available` as their `organization_installation_preference`, and so will plugins added afterward. Both `manual` and synchronized marketplaces accept the write. A member's personal marketplace answers `403`.